**Threat model worksheet for self-hosted Claude Managed Agents**

Use this worksheet when you host both the Managed Agents service (`cma-server`) and the sandboxes. A worker, in the rows below, is the program that runs an agent's shell and file tools: an `ant beta:worker` command or an SDK worker.

| Assumption to test | What holds | Action |
| --- | --- | --- |
| "The worker confines `bash`." | It does not. `bash` is a real shell with the worker process's permissions and network access. | Examine what the worker runs in, because isolation comes from there. |
| "We must build per-session containers ourselves." | The Docker Compose stack and the `cma-sandboxes` Helm chart start each session's worker in a container or pod of its own. | For workers that you start yourself, use a disposable container or VM holding nothing you need to protect. |
| "Agent-written code stays in sandboxes." | Dynamic workflows have agents write scripts that run in the server's own process, outside any sandbox. | Workflows are on by default, so review how they run on your server. |
| "Anthropic watches for unusual usage." | That job is now yours. | Assign an owner. |

The last row has a broader basis. The security model for self-hosted sandboxes applies here with two differences. First, whatever it assigns to Anthropic passes to you, including securing the server, hosting memory stores, and detecting unusual usage. Second, its suggestion of a separate workspace and environment for each trust boundary does not carry over. Each trust level needs a deployment of its own.